Claude Console's Playground loses two options in a workspace that has a customer-managed encryption key (CMEK): **History** and **Share** are both turned off. Browser storage changes as well, since new prompts and responses are not saved there. These changes apply to workspaces on Claude Platform that use the customer's key.